Bundle credential secrets in Claude Tag are never handed to Claude by Claude Tag, and they appear in no response from the Claude Tag API (beta, available only to Claude Enterprise organizations). One exception matters. Claude reads what the outside service sends back, so a service that repeats the secret in its response exposes that secret to Claude.